A seed distributor pulls every container image from its own registry, and the engineer exposing the order-tracking server to claude.ai wonders where those addresses go.

In a Docker Compose deployment of an MCP tunnel for Claude Enterprise, they go in `.env`, which sets four variables:

```bash
TUNNEL_ID=tnl_01...
TUNNEL_DOMAIN=abc123.tunnel.anthropic.com
PROXY_IMAGE=us-docker.pkg.dev/anthropic-public-registry/images/tunnel-gateway@<gateway-digest>
TUNNEL_CLIENT_IMAGE=us-docker.pkg.dev/anthropic-public-registry/images/tunnel-client@<client-digest>
```

The ID and domain are examples; an Owner copies the real values from the tunnel's page in claude.ai. The digests are the ones from the release that the engineer verified. Because the distributor copied that release to a private registry, `PROXY_IMAGE` (the proxy, `tunnel-gateway`) and `TUNNEL_CLIENT_IMAGE` (`tunnel-client`) take the copies' addresses in place of the `us-docker.pkg.dev` ones. Should the company later make another install of this existing tunnel, that install uses the same tunnel ID and domain.